**Languages with few digital resources**

Even if a language has comparatively few digital resources, Claude keeps meaningful capabilities in it, although its particular strength lies in widely spoken languages. The general rule is that Claude can take in and produce text in most world languages written with standard Unicode characters, with quality that differs from language to language. These points describe the scope of multilingual support on Claude Platform.